Every notice Zoom sends to a freelance programmer's server is being rejected. He hashed only the request body and wonders what text he was supposed to hash.

The answer, according to the authentication guide of the partner-built Zoom plugin in Anthropic's knowledge-work-plugins repository, is a message with three parts joined by colons: the literal `v0`, the value of the `x-zm-request-timestamp` header, and the body serialized with `JSON.stringify(req.body)`. That message is run through HMAC-SHA256, a keyed hash, with the webhook secret as the key, and the result is written as hex. The expected signature is that hex digest with `v0=` placed in front.

```javascript
const message = `v0:${req.headers['x-zm-request-timestamp']}:${JSON.stringify(req.body)}`;
const signature = crypto
  .createHmac('sha256', secret)
  .update(message)
  .digest('hex');

const expected = `v0=${signature}`;
```

His version lacked the `v0` part and the timestamp, so his digest could not match the one this pattern produces.